**Posture result changed, but nobody touched any settings. Bug?**

*We compare Security posture responses from the Compliance API week to week. A control's result differs from last week, and our admins changed nothing.*

That can happen without a bug. The endpoint `GET /v1/compliance/organizations/{organization_id}/security_posture` evaluates every security control again on each call, and your settings aren't the only input. A result can change with no setting changed, for example when an end date comes or when Anthropic changes a recommended value.

Your comparison job shouldn't treat every difference as proof of an admin's edit. When a control's `status` or `rating` moves, compare the rest of the entry in your two saved responses, including `current_value`, `desired_state` and `attestation`, to see what else differs.